**The SDK computer toolset class (Python and TypeScript, beta)**

Anthropic's SDK for Python and its SDK for TypeScript each offer a computer toolset class, currently in beta. The class does two jobs for computer use, the Claude API tool for operating a desktop: it parses every action that Claude requests, and it builds the result for that action. In these two languages it is the recommended place to begin a computer use integration.